**Quarterly housekeeping runbook for a Claude Console organization**

Run this checklist with the Claude Admin API, the programmatic interface to an organization's members, workspaces, invites and API keys, and with the reporting APIs beside it.

**Review keys.** List the active keys and read `expires_at`, which is `null` for a key that has no expiration. In Python:

```python
client = anthropic.Anthropic()

for api_key in client.organization.api_keys.list(limit=10, status="active"):
    print(api_key.id, api_key.name, api_key.expires_at)
```

Look at how each key is being used, rotate keys periodically, and give vaguely labeled keys and workspaces meaningful names and descriptions.

**Review people.** Audit member roles and permissions. Delete pending invites that nobody needs any longer, and archive workspaces that have fallen out of use.

**Verify every removal.** Any request that takes access away must be checked for success. If it fails, the access is still there.

**Review consumption.** The Usage and Cost Analytics API, which is in beta, tracks usage at `/v1/organizations/analytics/usage` and costs at `/v1/organizations/analytics/cost`. An older job may still call the Usage and Cost API, which is the legacy API for this data.

**Review limits.** The Rate Limits API reads the limits configured for the organization and for its workspaces. It can also set workspace rate limits when the quarter's traffic calls for a change.

**Review Claude Code.** The Claude Code Analytics API reports on developer productivity and on adoption of Claude Code.

**Review webhook registrations.** Organization webhooks let you register endpoints for events about enforcement actions on your organization's user profiles. Check that the endpoints your team registered are still the ones it wants.